**Q: A colleague told me Reversia bills by subscription instead of by the word. Is that right, and does it work out cheaper?**

Your colleague is right. Reversia, the Paris-based platform that translates Shopify stores with Claude, charges a flat monthly subscription rather than per-word rates. On cost, the company estimates that this runs 70–80% less than traditional per-word translation pricing for a typical store. That range is Reversia's own estimate, reported in Anthropic's case study, and it is tied to a typical store. The case study describes the flat subscription model as Claude-powered, and it also notes that Reversia adds no per-language surcharge across its 110+ supported languages.